Two days after the dispatch tools were pulled from the sales channel at a drone surveying company, Claude is still using them there. The developer's removal call succeeded, so it looks like a bug.

The behavior is expected when a second attachment exists. The tools are a Claude Tag Bundle, a named set of access that can be attached to Slack channels and workspaces, and each attachment is a separate Bundle target. Detaching deletes one target. A Bundle attached to the workspace also reaches that workspace's channels, so Claude keeps the access in the sales channel through it.

The fix starts with checking where the Bundle is attached. That check exposes the other attachments and supplies each Bundle target's ID, which a detach request needs along with the Bundle's ID. The Claude Tag API that handles this is in beta and limited to Claude Enterprise organizations.